**I'm writing a Python script to take our S3 bucket off an EFS workspace. A colleague says I should also touch the human review setting. Why would I?**

Your colleague has a point. With Enterprise Frontier Safeguards (EFS, in beta), Anthropic might refuse to detach a customer-owned Amazon S3 bucket if the request leaves Anthropic Human Review off. The same Admin API request can set `inference_data_privacy.human_review` to type `enabled`, and that switches Anthropic Human Review back on for the workspace. In the Python SDK:

```python
client = anthropic.Anthropic()

workspace = client.beta.organization.workspaces.update(
    "wrkspc_01JwQvzr7rXLA5AGx3HKfFUJ",
    inference_data_privacy={
        "safeguards_storage": {"type": "internal"},
        "human_review": {"type": "enabled"},
    },
    betas=["efs-2026-10-01"],
)
```

Here `safeguards_storage` set to `internal` is the detach, and `efs-2026-10-01` is the beta that the call passes.